# Delete, archive, disable: removal actions on Claude Platform on AWS

IAM actions in the `aws-external-anthropic` namespace follow a `VerbNoun` pattern, but the verb for removing a resource varies. Three resources on Claude Platform on AWS show the differences.

**User profiles use `Delete`.** `DeleteUserProfile` authorizes `DELETE /v1/user_profiles/{id}`. On that same path, `GetUserProfile` authorizes `GET` and `UpdateUserProfile` authorizes `POST`. On `/v1/user_profiles`, `POST` maps to `CreateUserProfile` and `GET` to `ListUserProfiles`. A sixth action, `CreateUserProfileEnrollmentUrl`, covers `POST /v1/user_profiles/{id}/enrollment_url`.

**Workspaces use `Archive`.** Hard deletion is unavailable for workspaces, and `ArchiveWorkspace` survives a deny on `aws-external-anthropic:Delete*`. Closing off all writes under `/v1/organizations/workspaces` takes a deny on three actions: `CreateWorkspace`, `UpdateWorkspace`, and `ArchiveWorkspace`.

**Key registrations use `Disable`.** A customer-managed encryption key (CMEK) registration records that an AWS KMS key ARN is registered with the organization. On `/v1/organizations/external_keys`, `POST` maps to `RegisterKey` and `GET` to `ListKeys`. On `/v1/organizations/external_keys/{id}`, where `{id}` is the KMS key ARN in URL-encoded form, `GET` maps to `GetKey`, `POST` to `UpdateKey`, and `DELETE` to `DisableKey`.

Despite its name, `DisableKey` does not disable anything in AWS KMS; none of the five actions creates or alters the KMS key. It removes the registration, and it is refused while a workspace still relies on the key. Its HTTP method is `DELETE`, yet IAM wildcards match action names, and neither `DisableKey` nor `RegisterKey` matches `Create*`, `Update*`, or `Delete*`. A complete write block on these routes denies `RegisterKey`, `UpdateKey`, and `DisableKey`.